Options labeled `None` or `Other` are redundant when a question already comes with a Skip button and a free-text box for custom answers. AskUserQuestion always provides both, according to create-cowork-plugin, a skill in Anthropic's knowledge-work-plugins repository, so that skill has Claude omit those two options. The same guidance sends Claude's questions to the user through AskUserQuestion while a plugin is being built, and warns against treating "industry standard" defaults as correct.